**Adding up a TypeScript batch without overcounting**

Lucía's script sends a list of unrelated prompts to audit a web agency's repositories. She adds every cost she sees to one variable, and runs with background work come out too high.

In the TypeScript Claude Agent SDK, a `query()` call can yield several results, and each `total_cost_usd` is that call's running total. The per-call variable should be overwritten, then added once after the try/catch:

```typescript
import { query } from "@anthropic-ai/claude-agent-sdk";

const prompts = [
  "Read the files in src/ and summarize the architecture",
  "List all exported functions in src/auth.ts"
];
let totalSpend = 0;

for (const prompt of prompts) {
  let callCost = 0;
  try {
    for await (const message of query({ prompt })) {
      if (message.type === "result" && message.total_cost_usd > 0) {
        callCost = message.total_cost_usd;
      }
    }
  } catch (error) {
    console.error(`Call failed: ${error}`);
  }
  totalSpend += callCost;
}
```

The `> 0` check keeps a zeroed result from a crash from erasing the last real value. This pattern is for independent calls with no `resume` or `continue` option, and the sum is a client-side estimate.